**Troubleshooting: risk detection costs and stopped checks in self-hosted Claude Managed Agents**

Risk detection is the self-hosted Claude Managed Agents feature whose checks have a model review agent sessions. These entries cover three billing-related surprises.

**Symptom: Claude Haiku 5.5 charges show up from your inference provider, although your agents run on a different model.**
The inference provider is the service through which your server makes model calls. Each risk detection review is a call to Claude Haiku 5.5 sent through that provider, and the provider bills you for it. Risk detection is therefore one possible origin of the charges. An administrator can open the **Risk detection** page to see the cost of the most recently completed check.

**Symptom: risk detection checks stopped during a day of heavy review.**
One cause to consider is the daily spend limit. Checks halt once spend reaches $2,000 USD in a day, and the amount is calculated at list prices. If your session volume brings you near that limit, an administrator can reduce the workload by selecting fewer agents to review.

**Symptom: the cost on the Risk detection page did not move after you deselected agents.**
The number shown to administrators belongs to the last check that completed. A check that finished before your change reflects the earlier selection of agents. Checks after the first one run daily, so return to the page once the next one has completed.